**A mentoring conversation about configuring Claude's code execution tool**

**Junior engineer:** I want Claude to write files and run shell commands through the Claude API. Do I declare two tools?

**Senior engineer:** Only one. Put this in `tools`:

```json
{"type": "code_execution_20250825", "name": "code_execution"}
```

It needs no additional parameters. Claude automatically gains `bash_code_execution` for shell commands and `text_editor_code_execution` for viewing, creating and editing files, code included.

**Junior:** Can I rename it to `sandbox` to match our naming scheme?

**Senior:** No. Both fields are fixed. `name` must be `code_execution`, and `type` picks the version: `code_execution_20250825`, `code_execution_20260120` or `code_execution_20260521`. Every supported model accepts all three, although on Claude Haiku 4.5 the newer two behave like the first.

**Junior:** What does writing a file look like?

**Senior:** The call's input is something like `{"command": "create", "path": "new_file.txt", "file_text": "Hello, World!"}`. The result content is:

```json
{"type": "text_editor_code_execution_create_result", "is_file_update": false}
```

That `false` tells you no file existed at the path before.

**Junior:** Will `new_file.txt` be there for my next request?

**Senior:** Only if you stay in the same container, because each request otherwise gets a new one. Whenever Claude runs code, the response includes a top-level `container` object holding an `id` and an `expires_at` timestamp. Pass the `id` in the top-level `container` parameter of your next request. After the container expires, referencing it returns an error, and you resend without `container` to get a new one.